**Synced plugins disappear, locally installed ones stay**

In a Claude Desktop Code tab session, a developer may see that plugins installed with Claude Code on their own computer keep loading while the plugins and skills synced from the organization and their account are gone. At the same time, the Claude Code command line no longer loads plugins synced from their claude.ai account. This pattern results from a Team or Enterprise organization switching plugins and skills off for all members, using the switch under Policy in Organization settings.